**Q: Our router bounces between Claude Haiku 5.5 and other Claude models. Does reasoning carry in both directions?**

It mostly carries away from Haiku 5.5 and not toward it. Preserved thinking decides which thinking blocks from earlier turns a model can use. Every model with preserved thinking reads blocks from Claude Haiku 5.5, with two exceptions: Claude Fable 5.1 and Claude Mythos 5.1.

In the other direction, Haiku 5.5 can't read blocks from the Claude Fable or Claude Mythos models, Claude Opus 5.6, Claude Opus 5.5, Claude Opus 5, Claude Sonnet 5.6, or Claude Sonnet 5.5. When your router sends such a history to Haiku 5.5, the API drops those blocks for that request without an error. Keep them in the history, since the original model reads them again when you switch back.